"AI Fluency for pK–12 educators," the Claude Academy course created with Teach For America, recommends that learners have access to an AI tool so that they can practice hands-on. Its examples use Claude.ai. That choice does not limit participants, because any AI tool will work for the practice that the course asks them to do.